**Q: What's the difference between "0 (checked)" and "not checked" in the ncr-writeup containment table?**

They report two different states. In the ncr-writeup skill of Anthropic's Claude for Manufacturing plugin, the human-readable containment table of a nonconformance report (NCR) builds its quantity cell from the `checked` field, not from `qty`. A checked location with none on hand says "0 (checked)". An unchecked location says "not checked" with no number, and never "0 parts," because a zero there would be a false statement. The skill's example:

| Location | Suspect qty | Action | Urgency |
|---|---|---|---|
| Installed at customer | **not checked** | Confirm with the customer whether any of the lot was installed | immediate |
| Finished goods | 0 (checked, none on hand) | — | routine |